Patrons of a public library's "ask a librarian" chat get their reading suggestions through a home-made trick. The backend requests three short answers from Claude one after another so that something appears early, and the pieces often repeat each other.

One streamed request to the Claude Messages API does this job. Setting `"stream": true` makes the API send the response incrementally as server-sent events (SSE), where each event has a named type and JSON data. The sequence is fixed:

1. `message_start` opens the stream.
2. The content blocks follow, each made of `content_block_start`, one or more `content_block_delta` events and `content_block_stop`.
3. One or more `message_delta` events come next.
4. `message_stop` is the final event.

The chat can show text as the deltas arrive and treat the reply as complete at `message_stop`.